Most flagged conversations load fine in a podcast-transcription service's review panel, but a handful return 404. The developer's code marks these as lost right away.

That is premature. When only some Safety Cases API message reads (requests to read a flagged message) return 404, first check the request against the limits on message reads. Then try again later, because the error can be temporary.

A 404 that lasts has two possible causes shared by Claude Platform, Claude Platform on AWS, and Claude Models on Google Cloud (Anthropic managed): the message has expired or is no longer flagged, or none of your Safety Cases lists it. Each platform has further possible causes too. If the retry fails, investigate another way, through the message's Transcript in the workspace's Case bucket if it has one, or through your own logs.